The wrapper function in a comic-book localization pipeline accepted a `helpers` argument, ready to forward the letterer and glossary agents each time a job started. There turned out to be nowhere to forward it.

Starting a multiagent session in Claude Managed Agents (beta) takes no roster argument. The roster, meaning the agents a coordinator may delegate to, is resolved from the coordinator's saved `multiagent` config, set through `agents.create()` or `agents.update()`. The session call names only the coordinator. With the Python SDK:

```python
session = client.beta.sessions.create(
    agent=orchestrator.id,
    environment_id=env.id,
    budget={"type": "limit",
            "max_list_cost": {"amount": "2500", "currency": "USD"}},
)
```

The `budget` is there because this coordinator has dynamic workflows on, and such a session should get one; the amount is in cents, so "2500" is $25. The wrapper can drop its `helpers` argument, since the client creates one session and reads one stream.